**Before I draft my own, I'd love to know what ground Anthropic's five insurance sample chats cover. Are they all sales pitches?**

No. Two of the five describe products, and the rest handle other situations. In Anthropic's customer support agent guide for Claude, the Python `EXAMPLES` string for Acme Insurance contains these exchanges, in order:

1. A customer asks for commercial insurance, a product Acme doesn't offer.
2. A customer asks about business hours.
3. A shopper wants to know what car insurance Acme offers.
4. Someone asks to hear about electric car insurance.
5. A customer requests a car insurance quote.

The set therefore spans a polite decline, a simple factual lookup, two product overviews, and a request that leads toward the quoting tool. Five samples also satisfy the guide's advice to include at least 4–5.